# Code review: a script that adds a repository to a Claude Tag Bundle

A Claude Tag Bundle lists the GitHub repositories that Claude can use from Slack. This Python change uses the Claude Tag API (beta, Claude Enterprise only) and was meant to add `acme/web` to a Bundle whose write access list is `["acme-labs/*", "acme/api"]`.

```python
client = anthropic.Anthropic()

result = client.beta.organization.claude_tag.bundles.repositories.update(
    "capp_011CZkZjLP1cWxj5EtMmdgbq",
    repositories=["acme/web"],
)
```

**Blocking: this call removes access.** `update` does not append. It replaces each list it receives, so `acme-labs/*` and `acme/api` would be dropped. The read-only list survives, since the call doesn't send it. Adding means sending all current entries plus the new one.

**Blocking: don't fix it with an old copy.** Pasting in a list saved earlier has two risks. It can omit a repository that someone added in claude.ai since then, which removes it. It can also hold the former name of a renamed repository, which can grant access to another repository that took that name.

**Suggested revision:** read first. One `retrieve` call returns the write list in `repositories` and the read-only list in `read_only_repositories`.

```python
client = anthropic.Anthropic()
repos = client.beta.organization.claude_tag.bundles.repositories

current = repos.retrieve("capp_011CZkZjLP1cWxj5EtMmdgbq")

result = repos.update(
    "capp_011CZkZjLP1cWxj5EtMmdgbq",
    repositories=[*current.repositories, "acme/web"],
)
```

The response holds both lists, with `repositories` now `["acme-labs/*", "acme/api", "acme/web"]`. An edit made in claude.ai between the read and the update is still removed, because the sent list leaves it out.